**A call needs my approval, yet the thread still says `running`**

*Chatty aside: I spent an hour hunting for some special "partially blocked" status in Claude Managed Agents. Does one exist for async tools?*

There isn't one. Async tools (beta, header `managed-agents-2026-04-01`) add no status, stop reason, or event type. What they change is the points at which a thread's status changes.

A thread stays `running` while the agent responds, a script computes, or the server runs a call, and this holds even when another call waits on you. Your approval can therefore be pending while other work keeps the thread active. The session as a whole goes idle only when none of its threads is `running`.